A script that builds a roster of course completions for a Claude Enterprise organization has two prerequisites. The organization must not have HIPAA readiness enabled, and the script must authenticate with an Enterprise Admin API key holding the `read:academy` scope. With both in place, it can read who took each course and who finished it. The data comes from the Admin API's endpoint for Claude Academy enrollments, added on December 21, 2026.